Webinar registration settings, managed domains, trusted domains and options on a Zoom account have no `:admin` scope listed. Registration settings are read with `account:read:registration_settings:master` and changed with `account:update:registration_settings:master`. Managed domains use `account:read:managed_domains:master`, trusted domains use `account:read:trusted_domains:master`, and updating options uses `account:update:options:master`. These `:master`-only entries come from the granular OAuth scopes reference in the oauth skill of the partner-built Zoom plugin, in Anthropic's knowledge-work-plugins repository.